Tasting notes for 250 coffees are needed by a roaster's subscription site, with no rush: the new catalogue launches next week. The developer's first draft is a Ruby loop that asks Claude about one bean at a time.

A Message Batch submits them all in one call. In the Claude Ruby SDK, `client.messages.batches.create` takes `requests:`, an array of hashes. Each hash has a `custom_id`, the developer's label for that request, and `params`, which holds `model`, `max_tokens` and `messages`.

```ruby
batch = client.messages.batches.create(
  requests: [{
    custom_id: "request-1",
    params: {
      model: :"claude-opus-5-6",
      max_tokens: 16000,
      messages: [{ role: "user", content: "Write tasting notes for a washed Kenyan coffee" }]
    }
  }]
)
puts "Created #{batch.id}"
```

The call returns a batch object. Its `id` should be stored, since a batch can take up to 24 hours and the ID is what later calls use to check status and read results.